**Our logs are full of JSON from different Claude API calls. How would I recognize the response from an invite lookup?**

Look at two fields. In the example response of the Get Invite endpoint (`GET /v1/organizations/invites/{invite_id}`), which retrieves an organization invite by ID, the top-level `type` is `"invite"` and the `id` starts with `invite_`. This excerpt shows both:

```json
{
  "id": "invite_015gWxCN9Hfg2QhZwTK7Mdeu",
  "type": "invite"
}
```

Be careful to read the top-level `type`. The same example response has a second `type` nested inside the `created_by` object, and its value there is `"user_actor"`.